How long can a leaked credential stay valid? In a Claude Platform organization, the window shrinks when keys get a short expiration, or when the organization adopts Workload Identity Federation and authenticates with short-lived tokens in place of keys. An Enterprise Admin API key in a Claude Enterprise organization is different, because it has no expiration. Restricting trusted addresses doesn't answer the question at all: the IP allowlist (beta) governs where a key works, and combining it with a time limit is safer than relying on it alone.